# How to build user messages for a chat interface with the TypeScript Agent SDK

**Step 1: fill the required fields.** Every `SDKUserMessage` in `@anthropic-ai/claude-agent-sdk` needs `type: "user"`, a `message` of the Anthropic SDK's `MessageParam` type, and `parent_tool_use_id`, typed `string | null`. Add optional fields only as needed. They are `uuid`, `session_id`, `agent_id`, `origin`, `priority`, `shouldQuery`, `client_composed`, `isSynthetic`, `pasted_content`, `inline_pastes` and `tool_use_result`.

**Step 2: mark text that the user pasted into the prompt.** On TypeScript Agent SDK v0.3.280 or later, `inline_pastes` names the parts of `message.content` that were pasted, with one string for each paste:

```typescript
const log = "Error: connection refused";

const question: SDKUserMessage = {
  type: "user",
  message: { role: "user", content: `Why do I get ${log} on startup?` },
  parent_tool_use_id: null,
  inline_pastes: [log],
};
```

Claude Code may surround each listed paste with `<pasted_content>` tags in place, which lets Claude separate pasted material from what the user wrote. It reads the first 100 entries that aren't blank and ignores any others. If `message.content` has several text blocks, only pastes that are in the last text block or fill a whole block get wrapped.

**Step 3: support a change of direction mid-turn.** To redirect Claude without losing a shell command that is still running, combine a `uuid`, `priority: "now"` and a human `origin`. Moving the command to the background requires Claude Code v2.1.286 or later.

```typescript
import { randomUUID } from "node:crypto";

const message: SDKUserMessage = {
  type: "user",
  message: { role: "user", content: "Skip the integration tests and summarize what you have so far" },
  parent_tool_use_id: null,
  uuid: randomUUID(),
  priority: "now",
  origin: { kind: "human" },
};
```